The description of Anthropic's on-demand webinar "Enterprise Readiness: A CISO's Guide to Deploying Claude" opens with a claim about the role of security teams: "The best security teams don't block AI." In Anthropic's view, these teams lead the rollout instead, and they do so with full visibility into three things: who uses the AI, what data it touches, and what agents can do.